The Compliance API Activity Feed is not a complete record of plugin archive downloads made through the Claude Enterprise Plugins API. For member-owned plugins it can log a `claude_plugin_archive_accessed` event, but the Plugins API returns the files even when the feed records nothing. For organization-owned plugins, the feed does not record archive downloads at all.